**If I add `acme/*` to a Claude Tag Bundle today, is that a snapshot? I figured I'd need to update the Bundle whenever we create a repo.**

It isn't a snapshot. An `owner/*` entry in a Bundle's write access list (`repositories`) names every repository that the GitHub App reaches in that GitHub organization, and it extends to repositories that the App reaches later. Once the App reaches a new `acme` repository, the existing entry covers it with write access, and no Bundle update is needed. If you want the set to stay fixed, list individual `owner/repo` entries instead. The Claude Tag API is in beta and available only to Claude Enterprise organizations.